**Q: Quick way to test that `disableSideloadFlags` is active in Claude Code?**

Try to load a plugin directory from the shell on a machine that has received the managed settings, which are the settings an organization's admin deploys to its users:

```bash
claude --plugin-dir ./any-mod
```

When managed settings set `disableSideloadFlags` to `true`, Claude Code exits at startup with a message that starts:

```text
--plugin-dir is disabled by your organization's managed settings (disableSideloadFlags)
```

The setting covers more than that one flag. It also rejects `--plugin-url`, `--agents` and `--mcp-config`, and it keeps mods that Claude writes during a session from loading. A mod is a plugin that runs code inside Claude Code.